A customer-survey analytics firm paces its Claude API traffic with a home-made throttle. The ceilings in its config file were typed in by hand months ago, one set for the organization and one for each workspace, and nobody is sure they still match what is configured. The engineer wants the throttle to read the real values at startup.

The Rate Limits API fits this need. Released on April 24, 2026, it lets administrators programmatically query the rate limits configured for their organization and for its workspaces.

Because the API is meant for administrators, the lookup belongs in a job that one of the firm's administrators sets up. That job queries the organization's limits and each workspace's limits, then writes the results into the throttle's configuration in place of the hand-typed numbers.